`stop_reason: "tool_use"` on a Claude API response does not guarantee that every tool call in it has been carried out, including a call to the web fetch tool. Web fetch is a server tool that the API normally runs during the request. If Claude calls it together with a client tool in a single group of parallel tool calls, the response comes back before the fetch has run. The application executes its client tools and sends their `tool_result` blocks, and the API then performs the fetch.